Ravi sells bicycle parts and fears that handing over a sample from his first clip will make every later clip repeat the same sentence about brake pads.

According to the QuickDesign skill's voice-continuity reference, that does not happen. The `audio_urls` parameter of Seedance 2.0 R2V (reference-to-video), passed in the QuickDesign CLI as `--reference-audio`, locks the voice character across segments: timbre, pacing and accent feel. It does not dictate what is said. The words of each segment come from that segment's prompt, written as quoted speech in the form `The person says: "..."`. Ravi can reuse one audio file for every segment and write a fresh line each time, one about tyres and another about lights, and the speaker keeps sounding like the same person.